# Pull request: fix paths in the research agent's system prompt

**Scope.** The research agent runs on Claude Managed Agents (beta, header `managed-agents-2026-04-01`) in a `self_hosted` environment, served by the `ant` CLI worker:

```bash
ant beta:worker poll --workdir /data/research
```

**Problem.** Our prompt was written for Anthropic's cloud sandboxes, which keep skills and repositories in `/workspace`. Nobody could say where finished summaries ended up on our host.

**Change 1: skills location.** The worker downloads skills to `<workdir>/skills/<name>/`, so ours sit under `/data/research/skills/`. Any working directory other than `/workspace` calls for a system prompt update that lets Claude locate the skill files, and the prompt now gives that path. Dropping `--workdir` would not send us back to `/workspace`: without the flag (or `workdir` in an SDK worker, `Workdir` in Go) the worker uses the current directory.

**Change 2: no reliance on `/mnt/session/outputs`.** That directory does not exist in self-hosted sandboxes. The instruction to copy deliverables there is part of the session's system prompt on cloud sandboxes only. Our worker uploads nothing, and files remain wherever the agent writes them, typically below the working directory.

**Change 3: one collection directory.** New prompt line:

```text
Save final deliverables in /data/research/outputs.
```

The prompt has to give a full path, and the worker's file tools must be able to write there. A directory inside the working directory qualifies, just as `/workspace/outputs` would for a working directory of `/workspace`.

**Rejected alternative.** We considered `/mnt/share/reports`, which lies outside the working directory. That option needs an SDK worker with the directory added to `allowed_roots` (TypeScript `allowedRoots`, Go `AllowedRoots`), and we run the CLI worker.